After finishing a planning session for hiring in a new country, an in-house lawyer at a medical device company closes her laptop. A week later she wants to know where the record of that session was saved so she can find it again.

She ran the `expansion-kickoff` skill from the employment-legal plugin in Anthropic's claude-for-legal repository. The skill's final instruction has Claude create a tracker file on completion, one per country, at this path:

```
~/.claude/plugins/config/claude-for-legal/employment-legal/expansion-[slug].yaml
```

Here `[slug]` is a placeholder that identifies the country. The YAML file sits in the same folder as the plugin's `CLAUDE.md` configuration. It is the persistent tracker that the skill promises, and `/employment-legal:expansion-update [country]` is the command for updating it later.